**I need to turn this Security posture activity into one plain sentence for an alert. What is it saying?**

```json
{
  "created_at": "2026-10-20T15:04:00.220114Z",
  "control": "directory_sync_enabled",
  "action": "attested",
  "status": "accepted_risk"
}
```

A suitable sentence: "At 15:04 UTC on October 20, 2026, someone attested that the `directory_sync_enabled` control is not in place and that the organization accepts the risk." In the Compliance API Activity Feed, `"action": "attested"` means an attestation (a person's recorded statement about a security control) was recorded for a control that had none. `"status": "accepted_risk"` is the value of that statement, Accepted risk. For this activity, `created_at` is the time the person attested. To name that person, read the `actor` object in the full activity.